**Passing an empty or null base URL to the `HttpRequest` builder**

*Our Java utility code hands the builder an `Optional<String>` in one place and a possibly null string in another, then null-checks `request.baseUrl()` later. How much of that survives the upgrade to the Claude SDK for API version `2026-10-21`?*

Both builder calls need work. The `baseUrl(Optional<String>)` overload is removed from the `HttpRequest` builder, and `baseUrl(String)` no longer accepts `null`. Resolve the value to an actual string first, then pass it in. Skipping the call is not a way out, because `build()` throws an `IllegalStateException` when no base URL is set.

The read side gets simpler. `HttpRequest.baseUrl()` keeps its `String` return type, and in this version the result is never `null`, so your later null check can be deleted.